**How to Control Auto Mode for an Organization in Claude Code**

Claude Code's permission mode decides how tool calls get approved. In auto mode, a classifier checks each call in place of a manual prompt. Admins govern it through managed settings, and individual users have their own way to change modes.

**1. Pin a default for everyone.** Set `defaultMode` in managed settings to fix an organization-wide default permission mode. Garner Health offers an example of a managed-settings rollout: according to Anthropic's August 7, 2026 article, it used managed settings to make auto mode the default for all 550 of its employees. The result was one standardized software development lifecycle (SDLC) across the company, no longer reliant on hand-curated command allowlists.

**2. Or remove auto mode.** An admin who wants auto mode off entirely uses `disableAutoMode`. The two settings do different jobs: `defaultMode` pins the default, and `disableAutoMode` turns auto mode off.

**3. Check whether a default already exists.** When Anthropic announced on August 7, 2026 that auto mode would become the default for Pro, Max, Ultra, and Team plans, it made an exception for managed teams. If a Team admin had already set a default permission mode in managed settings, nothing changed for that admin's users.

**4. Tell users how to switch modes.** The control depends on the interface:

- In the CLI, press Shift+Tab.
- In the desktop app, use the mode dropdown.

For full configuration instructions, Anthropic points to the auto mode docs.